When Claude says it can't read one tab of a Google Sheets file, copy that tab's rows into a regular tab through Data, Data connectors, Extract, then repeat your request. The beta Claude for Google Workspace extension works with the extracted rows but not with the original tab, because that tab draws on BigQuery. Tabs of this type are called Connected Sheets.